"Both numbers are in range, so why is it rejected?" A developer of a fantasy-football recap writer calls Claude Opus 4.5 without thinking on Claude API version `2023-06-01`, sending `temperature` 0.8 and `top_p` 0.9.

The pairing causes the 400 error. A request that contains both `temperature` and `top_p` fails, even at the default values, on Claude 4.7 and later models, Claude Mythos Preview, Claude Opus 4.6, Claude Sonnet 4.6, Claude Opus 4.5 and Claude Haiku 4.5. The fix is to send one of them. `top_k` can accompany either, where it is accepted, and Claude Opus 4.5 without thinking accepts 0 or more:

```json
{
  "model": "claude-opus-4-5-20251101",
  "temperature": 0.8,
  "top_k": 40
}
```

On API version `2026-10-21`, none of the three parameters is accepted on any model.